# Glossary: four things a Claude Enterprise sign-out touches

These entries describe `POST /v1/organizations/users/{user_id}/sign_out`, an Admin API endpoint in beta for Claude Enterprise organizations. It requires the `write:members` scope and the header `anthropic-beta: admin-user-sign-out-2026-10-08`.

**Sign-in session.** This is the signed-in state of a browser or device. The request ends every session on the person's account. Because sessions belong to the account, the person is also signed out of their other organizations and any individual plan. Ending a session erases nothing that is already stored on the device, which matters when the device was lost or stolen.

**Trusted device.** This is a browser, computer, or phone that the person registered as trusted for sensitive actions. All of them lose that status across the whole account, and each one has to be registered again.

**OAuth token.** This is the credential that an app such as Claude Code or a third-party app holds. Tokens are the one item limited to the calling organization: those issued for it end, and the apps holding them must sign in again. A token nearly always fails immediately, and one hour is the longest it can last.

**Push-notification registration.** This is what lets Claude notify a phone, desktop app, or browser. Registrations are tied to the account, so their removal reaches beyond the organization too. The removal is asynchronous. It normally completes within a minute, occasionally takes longer, and isn't confirmed by a 200 response.

A related record lists the browsers on which the person chose to skip Claude's two-step verification. The request clears it, so the next sign-in on such a browser asks for the second step again. A 200 doesn't confirm that step either.